**Q: What is Black Duck Security Scanner?**

Black Duck Security Scanner is a plugin listed in the Claude marketplace, and its job is AI-powered security vulnerability scanning via Black Duck Signal. Signal is the Black Duck technology behind the analysis, while the plugin is the piece that you add to Claude. The listing has an "Add to Claude" link and says that it brings Signal's analysis directly into Claude Desktop. You can scan git changes, individual files or full projects. Be aware that scanned source content is transmitted to Black Duck's remote analysis endpoint for processing.